**Receiving events without holding a connection open**

Ingrid's agent runs behind a company proxy with a public address. She wants servers to call that address when something happens, instead of keeping a connection alive all day.

Webhook delivery in the MCP Events extension (SEP-3415, Final, created 2026-10-05) does this: the server POSTs signed events to an `https` callback URL. In the example Python client SDK from the non-normative appendix, she supplies the URL once when creating the client:

```python
client = MCPClient(
    server_url="...",
    webhook=WebhookConfig(
        url="https://proxy.example.com/hooks/client123",
    ),
)
```

The `webhook` setting is optional and global to the client, not repeated on each subscription. The secrets are per subscription: the SDK generates a `whsec_` secret for each one. If Ingrid prefers to supply her own, she passes `secret_provider=...` in the `WebhookConfig`. Webhook delivery applies only to event types whose server lists that mode.